**The Go session tool runner for Claude Managed Agents reconnects by itself. So can my own event loop just return if its stream drops? And which of the two sends the prompt?**

Your loop sends the `user.message`, and it must not return on a dropped stream. It has to reconnect until the turn is over. In the standard Go SDK pattern, your loop cancels the context shared with the runner as it returns:

```go
runCtx, stop := context.WithCancel(ctx)
go func() {
    defer stop()
    followSession(runCtx) // your event loop
}()
```

The runner, created with the beta method `client.Beta.Sessions.Events.NewToolRunner`, receives `runCtx`, so it stops when `followSession` returns. An early return therefore ends tool execution mid-turn, even though the runner handles its own reconnects while it is alive.